Zoom Realtime Media Streams (RTMS) is primarily a backend media ingestion service. The developer's backend receives the live media and processes it: audio, video, screen share, chat, and transcript. The `zoom-rtms` skill in the partner-built Zoom plugin for Claude places this point under a heading marked "Read This First (Critical)" and adds that RTMS is not a frontend UI SDK by itself.